Course registration at a university opens at nine sharp, and the first students to message the advising chat stare at a blank screen while a huge course catalogue is processed. Would loading it early be worth paying for? And should the overnight timetable-summary job do the same?

Claude API cache pre-warming, a `max_tokens: 0` request that writes the prompt cache in advance, trades a cache-write charge now for lower time to first token (TTFT) on the next real request. It pays off only when all three conditions hold:

1. Users notice first-request latency, as in chat, voice or other interactive apps.
2. The shared prefix is large enough that a cold write is noticeably slow.
3. A moment exists before traffic: app startup, worker boot, post-deploy or the start of a scheduled window.

The advising chat meets all three. The overnight job is background work and fails the first.